A regional newspaper tags its archive with one large bulk job before dawn, and editors open a style-guide chat at seven. The developer wants to slip one extra entry into the bulk job to get the style guide ready for the first editor.

The Claude API does not allow it. Getting the prompt ready means a prompt cache pre-warm, a request with `max_tokens: 0` that writes the cache without generating a reply, and such a request inside a Message Batches request is an `invalid_request_error`. Send it as a standalone Messages call shortly before the editors arrive. The cache entry expires on the usual TTL, so with the default cache that means within 5 minutes of the first question. Match the chat's `thinking` and `effort` settings.

```python
# Python SDK: a direct call, outside any batch
client.messages.create(
    model="claude-opus-5-6",
    max_tokens=0,
    thinking={"type": "adaptive"},
    output_config={"effort": "high"},
    system=[{
        "type": "text",
        "text": STYLE_GUIDE,
        "cache_control": {"type": "ephemeral"},
    }],
    messages=[{"role": "user", "content": "warmup"}],
)
```